`blocked_domains` (hosts a web tool cannot reach) and `allowed_domains` (the only hosts it can reach) share the same size rules in Claude Managed Agents. A list on `web_search` or `web_fetch` holds from 1 to 64 domains. Every domain is between 1 and 255 characters long. No domain may appear twice within one list. A list that breaks a rule draws a 400 `invalid_request_error` on agent create or update, or on a session create or update that supplies `tools`.